Epic offers an AI capability that helps physicians and nurses respond quickly to patient messages by providing drafts. Seth Hain, SVP of R&D at Epic, said in Anthropic's customer Q&A that use of it has to be monitored. In his account, an individual who uses the drafts without any edit a hundred percent of the time is using the capability incorrectly, and an individual who uses them zero percent of the time is also using it incorrectly.